`repository` and `author` are two metadata fields of `plugin.json`, the manifest of a Claude Code plugin. In the complete sample manifest from the plugin-structure skill's manifest reference (plugin-dev plugin, anthropics/claude-plugins-official), each is written as a JSON object. The `repository` object holds `type` and `url`, while `author` holds `name`, `email` and `url`. The values below are placeholders for an invented plugin.

```json
{
  "author": {
    "name": "DevOps Team",
    "email": "devops@company.com",
    "url": "https://company.com/devops"
  },
  "repository": {
    "type": "git",
    "url": "https://github.com/company/devops-plugin.git"
  }
}
```